A developer who builds internal tools used to cap how much his model could deliberate by setting a fixed allowance for thinking. After upgrading, he cannot find a way to do the same and asks what replaced it.

Claude Opus 4.7 does not support Extended Thinking with a fixed thinking budget. It offers adaptive thinking instead. According to Anthropic, adaptive thinking makes thinking optional at each step and lets the model decide from context when to use more of it. Opus 4.7 can answer simple queries quickly, skip thinking when a step doesn't benefit from it, and spend thinking tokens where they are most likely to be useful. Over an agentic run, Anthropic says, this can add up to faster responses and a better user experience.

Anthropic also said in April 2026 that adaptive thinking improved meaningfully in this release and that Opus 4.7 is less prone to overthinking.